A junior in-house lawyer has just finished discussing a new customer complaint with Claude. Now the case has to be logged, an older one needs its progress updated, and a follow-up job has to be recorded. She wonders whether Claude can only read her team's system or can also change it.

With LawVu, the platform for in-house corporate legal teams, the connection goes beyond lookups. According to LawVu's listing in the Claude marketplace, users can create new matters or intake requests, update matter status, and create tasks, all without leaving Claude. For the lawyer, that means opening a matter for the complaint, updating the status of the older matter, and adding the follow-up as a task, each written to LawVu from within Claude. The listed tools include `create_matter` and `create_task`.